**I put `"outlook_send_mail": "allow"` into a Windows user policy under HKCU, and Claude Desktop still asks before sending. What did I miss?**

The location is the problem. In Claude Desktop 18.57950.1 or later, a `toolPolicy` `allow` for a send tool of the local Microsoft 365 connector counts only if it comes from device management, from a bootstrap server that device management names, or from the Enterprise Admin Console. On Windows, device management means machine policy under `HKLM`, not user policy under `HKCU`.

When an `allow` from an accepted place names the tool exactly, Claude calls it in the Claude tab without asking the user. In Code, the calls instead follow the user's permission mode and approvals, as they would for a tool with no `toolPolicy` entry.